An integration engineer at an asset manager has to document where a new Claude add-on gets its market data, which areas that data covers, and where the full list of callable tools is written down.

For the LSEG Financial Analytics Plugin, a partner-built plugin in Anthropic's `anthropics/financial-services` repository, the data comes from the LFA MCP Server. The plugin connects to this server, which provides access to LSEG financial data and analytics across nine domains:

1. Bond Pricing
2. FX Pricing
3. Curves
4. Swaps
5. Options
6. Volatility
7. Quantitative Analytics
8. Time Series
9. YieldBook

The domains describe coverage at a high level. For the individual tools she opens the plugin's `CONNECTORS.md` file, which is the complete tool reference. Her document names the server, lists the nine domains and points readers to that file.